A `name` given to a federation issuer, a federation rule or a service account in Claude Platform's Workload Identity Federation (WIF) is checked against the regular expression `^[a-z0-9-]+$`. Its length must fall between 1 and 255 characters. That pattern permits lowercase letters, the digits 0 through 9 and hyphens, and no other characters. The value `build-agents-2` passes the check. The value `Build_Agents` fails it twice over, once for the capital letters and once for the underscore.